**Checking which supplied passages an answer relied on (Go)**

While debugging a retrieval pipeline, a developer often wants to see what Claude quoted from the passages sent as Claude API `search_result` blocks. The place to look is the response content, block by block. With the Anthropic Go SDK, convert each block with `AsAny()`, keep the ones of type `anthropic.TextBlock`, and read the cited text from that block's `Citations` field.

```go
for i, block := range response.Content {
    if text, ok := block.AsAny().(anthropic.TextBlock); ok {
        log.Printf("block %d cited: %+v", i, text.Citations)
    }
}
```